New hires on Amara's mobile team keep running her Claude Code slash command for jobs it was never meant for, and some leave out an argument it needs. She wants the file itself to set them straight.

Two parts of the documentation comment described in the plugin-dev plugin's command-development skill (GitHub repository anthropics/claude-plugins-official, file `documentation-patterns.md`) address these problems. PURPOSE explains why the command exists: the problem it solves, its use cases, and when to use it versus when not to. USAGE gives the basic syntax: the invocation pattern, which arguments are required versus optional, and default values.

In the template, both sit inside the HTML comment that follows the frontmatter:

```markdown
PURPOSE:
Detailed explanation of what this command does and why it exists.

USAGE:
  /command-name arg1 arg2
```

Amara would put the "when not to use" cases under PURPOSE and mark the required argument under USAGE.